**Hand-writing messaging tools that already exist**

Ravi, a backend developer, has started drafting tool definitions so that his planning agent can start helpers, message them and collect their reports. He can delete those drafts.

In Claude Managed Agents (beta `managed-agents-2026-04-01`), the `multiagent` block on an agent is what lets it delegate. The server automatically gives that agent, the orchestrator, three tools: `create_agent`, `send_to_agent` and `list_agents`. The workers it delegates to get `send_to_parent` the same way. Developers never define any of them, and the orchestrator needs no tools of its own.

Ravi creates the worker, then creates the orchestrator with a `multiagent` block listing it in `subagents.predefined_agents`. His worker's system prompt can name the supplied tool directly:

```python
system=(
    "You are a search worker researching one focused sub-question. "
    "Always finish by calling send_to_parent with your report."
)
```